A developer may switch a Claude API workload to a quicker model and find that tasks take as long as before. This can happen when the new model writes several times as many tokens or makes more calls, which uses up what its speed gained. The gains that a smaller Claude model usually brings are narrower than whole-task time: a higher output speed and a shorter wait for the first token, known as TTFT (time to first token).